A deputy general counsel at an industrial supplier remembers the time a junior lawyer nearly sent a stern letter to one of the company's own distributors. She wants some matters to go higher no matter who normally approves them.

The cold-start interview in the ip-legal plugin (anthropics/claude-for-legal) has a question for exactly this. After asking who signs off on takedowns, letters and lawsuits, it asks "what triggers an automatic escalation regardless of default approver?" It lists four common triggers: the counterparty is a current customer or partner; the counterparty is larger or better-resourced; the assertion involves a patent; or the matter is likely to attract press. The distributor case falls under the first. Her answer is recorded with the approval answers in the `## Enforcement posture` section of the plugin's practice profile.